# How to install and run the Browser Use Demo tests

Anthropic's claude-quickstarts GitHub repository includes the Browser Use Demo, a reference implementation of browser automation with Claude that uses Playwright and a containerized Streamlit interface. Its pytest test suite lives in `browser-use-demo/tests/`. These steps go from installation to narrower and narrower test runs.

**1. Install the test dependencies.** Either command works; the second uses the package's extras.

```bash
pip install -r test-requirements.txt
# or
pip install -e ".[test]"
```

**2. Run everything.**

```bash
pytest tests/
```

**3. Add an HTML coverage report.** After this run finishes, open `htmlcov/index.html` to view the report.

```bash
pytest tests/ --cov=browser_tools_api_demo --cov-report=html
```

**4. Narrow the run to a file, a class or a method.** Giving a file path runs that file alone. Pytest's `::` syntax then selects a class inside the file, and a second `::` selects one method of a class.

```bash
pytest tests/test_message_renderer.py -v
pytest tests/test_message_renderer.py::TestMessageRenderer -v
pytest tests/test_message_renderer.py::TestRenderMethod::test_render_string_message -v
```

**5. Filter by marker.** A marker is a label attached to tests, and the `-m` option selects by it. The first command below runs only the integration tests, the second runs the tests with the integration ones excluded, and the third runs the async tests.

```bash
pytest -m integration
pytest -m "not integration"
pytest -m asyncio
```